Personal context that should apply to all of someone's work in Claude, such as a formatting preference not linked to one job, doesn't need a plugin wrapped around it. The user can add a standalone skill for it, or add a connector on its own to link Claude to a tool. Plugins bundle these components for a specific job, but skills (instructions and knowledge for Claude) and connectors can also live outside them.